First "this saved me an hour" moments mark the Foundation phase of a legal Claude rollout, when teams review security and privilege, identify 2–3 champion teams, install pre-built plugins and connect 1–2 core systems. Measurable time savings and pull from other teams mark the Pilot, whose actions include demoing wins to adjacent practice groups. Skills shared across practice areas and fewer "how do I do this" support tickets mark Scale, when pilot learnings become firm-wide skills and the next wave of users is onboarded. Anthropic lays out this progression in the summary table of its legal adoption roadmap.